**Admin API retirement sequence for an Amazon S3 bucket under EFS**

The Claude Admin API procedure for ending use of a customer-owned Amazon S3 bucket with Enterprise Frontier Safeguards (EFS, in beta) has a fixed order:

1. Detach the bucket from each workspace.
2. Keep the bucket while it drains.
3. Delete its External Storage, which is Anthropic's record of the bucket.
4. Remove Anthropic's access.

Step 4 waits for the other three, so Anthropic keeps its access through the detach, the drain and the record's deletion.